Revenue formulas in a finished discounted cash flow (DCF) workbook should point to the consolidation column, which pulls the chosen scenario's assumptions, and not rely on nested IF formulas. Switching the Bear/Base/Bull case selector should update that column, and a sampled free cash flow (FCF) formula should reference the right assumption rows. Confirming these three points is the pre-delivery spot-check that the dcf-model skill in Anthropic's anthropics/financial-services GitHub repository assigns to Claude.